**How to report usage for each linked customer from your back end**

With Linked billing, part of the Claude Platform OAuth beta, each customer has a user profile in your organization. The Usage and Cost Analytics API reports usage for each user profile, so your server can read customer usage without opening the Claude Console. Its counting matches the Console's: requests that you pay for and requests that the customer pays for are both included.

1. **Get an Admin API credential.** An OAuth access token with the `org:admin` scope works, and so does an Admin API key.
2. **Leave the operator service account out of this job.** That account is the one your app uses for status checks and the unlink endpoint. By default its federation rule grants `workspace:developer`, not `org:admin`. Don't widen it with `org:admin`, since that scope covers the whole Admin API.
3. **Pick the usage endpoint or the cost endpoint.** Either can return one row for each user profile.
4. **Group by `user_profile_id` and by nothing else, and omit `time_bucket_width`.** Those two choices together give a single row per profile.
5. **Expect gaps.** A profile appears only if it had usage in the time range you asked for, so an idle customer has no row.
6. **Handle the null row.** When `user_profile_id` is null, the row collects usage that named no profile. It also collects usage that's metered outside requests, with code execution container time as one example. Keep it apart from the customer rows in your report.